# Worked example: a morning briefing in Claude voice mode

Dana is on a paid Claude plan and has connected Gmail, Google Calendar, and Slack. While getting ready for work, she opens the Claude app on her phone and taps the sound wave icon to start voice mode, the beta feature in which she speaks to Claude and Claude answers aloud. Daily planning is one of the things voice mode is particularly useful for, along with learning, creative thinking, interview practice, and capturing ideas.

**Step 1.** "Catch me up on my email." Claude uses her Gmail connection, which works the same way in voice mode as in text chat.

**Step 2.** "Check my calendar before my first meeting, and summarize the Slack thread about it." This request draws on two tools, and using several tools at once can add a short delay. Dana also knows that not every result can be shown on screen in voice mode.

**Step 3.** She wants to give Claude a URL, so she switches to text and types it, then goes back to voice. Nothing is lost, because the previous context carries over within the conversation.

**Step 4.** At her desk, Dana opens her chat history and rereads the briefing. Claude saves a textual transcript of an audio conversation there, just as it saves text conversations.

The plan matters in this example. Connected tools follow plan rules: the Free plan allows one connected tool, and paid plans allow more. On Free, Dana could have connected only one of the three. Google Docs is another tool Claude can use in voice mode once it is connected.